**Trying out a mod you just wrote for Claude Code**

Seeing a freshly written mod in action takes one step in the shell and one inside Claude Code. First move to the parent directory, the one that contains the mod's directory, and launch Claude Code pointed at the mod. The flag for that is `--plugin-dir`, shown here for a mod saved in `gallery`:

```bash
claude --plugin-dir ./gallery
```

Then type the slash command that the mod adds, such as `/gallery`, at the Claude Code prompt rather than in the shell.